A usage chart for an internal wiki assistant was supposed to compare how often Claude reads pages with how often it edits them. It shows a single bar, since the developer grouped Claude's tool calls by tool name.

Every command of Claude's text editor tool shares one name, `str_replace_based_edit_tool`. The four commands are `view`, `str_replace`, `create` and `insert`, and the one Claude wants appears in the `command` field inside the `input` of the `tool_use` block. All four also include a `path`.

```json
{
  "type": "tool_use",
  "id": "toolu_01A09q90qw90lq917835lq9",
  "name": "str_replace_based_edit_tool",
  "input": {"command": "view", "path": "onboarding.md"}
}
```

Grouping by `command` separates reads (`view`) from the three commands that change files, and grouping by `path` shows which pages are touched. Code that runs the calls should branch on `command` as well.